Freezing one set of eval inputs and looking at an integration in three conditions lets a developer check whether fixes to a Claude API harness, the code that builds requests and replays history, worked. The conditions are the harness as it stands, the same harness measured while invalidated reasoning is dropped, and the repaired harness. This A/B/C design suits projects that already have an eval and call models with preserved thinking, such as Claude Mythos 5.2 or Sonnet 5.5+, where edits to earlier turns break later `thinking` blocks. Its conditions are called Arm 1, Arm 2 and Arm 3 of the three-arm protocol.